**Two ways to hear more from a warehouse agent**

A logistics developer runs a stock-reconciliation agent on Claude Opus 5.5 through Amazon Bedrock's `bedrock-runtime`. Shift managers watch a feed of what it is doing, but entries are sparse.

The feed relies on progress updates, the short notes Claude writes between tool calls. This beta is enabled on `bedrock-runtime` by placing `thinking-display-updates-2026-08-18` in the request body's `anthropic_beta` array, alongside `display: "updates"`. Claude Opus 5.5 writes fewer notes at higher effort and in long tool-call chains.

Two approaches address the shortage:

1. Put a request for updates in the system prompt.
2. Follow the pattern called "Reminding a quiet agent to send progress updates": count the tool-calling steps that pass silently, then send a turn-scoped system message asking Claude for an update.

The first is an instruction written up front. The second has the application react to silence as it occurs.